# How `autoModeRules` shapes Auto mode in Claude Desktop on 3P

Auto mode is the mode in which Claude decides which actions need approval. An organization that runs Claude Desktop on 3P (third-party mode) can influence those decisions through the managed-configuration key `autoModeRules`, an object available since version 6.28899.2. The key tells Auto mode what the organization trusts and adds rules for what it blocks and allows. Its value is written exactly as the value of `autoMode` in Claude Code's settings, and it may be at most 16,384 characters long.

Four members of the object are arrays of strings:

| List | What it holds |
| - | - |
| `environment` | The hosts, repositories and services that Auto mode trusts |
| `soft_deny` | Actions that are blocked unless the user asked for them |
| `hard_deny` | Actions that are blocked even when the user asked for them |
| `allow` | Exceptions to the soft deny rules |

The two deny lists differ in whether a user's request can lift the block. They also differ in how exceptions treat them: a line in `allow` can overrule a `soft_deny` line, but it never overrules a `hard_deny` line.

These lists do not work alone. They join the app's own rules, the user's rules, and any rules in the Claude Code managed settings on the device.

Auto mode also has built-in rules, and the entry `$defaults` keeps them. An administrator starts each list with it, because a list written without `$defaults` can replace the built-in rules instead of extending them:

```json
{
  "environment": ["$defaults", "Our Git host git.example.com"],
  "hard_deny": ["$defaults", "Deleting release branches"]
}
```